**Q: Before I let my team try it, I want to confirm something. The escalation-flagger skill only drafts the message, and a lawyer still has to send it?**

That's right. The escalation-flagger skill in Anthropic's claude-for-legal commercial-legal plugin lists three things it does not do. It approves nothing; its role is to route a contract issue to the right approver. It does not choose among the options in its draft: a recommendation is included, but the approver makes the decision. And it does not send the escalation message. The skill drafts and shows it, and the lawyer sends it after reading it.